**When a lookup misses a city that is in the table**

Yuki, a student building a packing-advice app, keeps sample weather in a Python dictionary keyed by city name. Paris is in there, yet some runs come back saying no data is available. Printing the argument shows that Claude sent "Paris, FR".

With tool use on Claude Sonnet 5.5, the model may pass a value like that instead of a bare city name, so the tool's implementation may need to normalize its input. The mock weather tool in the Claude Cookbook notebook on extended thinking with tool use keeps the part before the first comma and trims whitespace. Yuki's function, called from her Anthropic Python SDK loop, can do the same:

```python
def weather(location):
    location = location.split(",")[0].strip()
    weather_data = {"Paris": {"temperature": 65, "condition": "Rainy"}}
    return weather_data.get(location, {"error": f"No weather data available for {location}"})
```

Both "Paris" and "Paris, FR" now reach the same entry.